**Delegating exports and retention settings**

Hiro manages data operations at a publishing house. Whenever he needs an export from Claude or wants to adjust how long data is kept, he waits for the company's busy Owner to do it.

The Privacy admin permission in a Claude Enterprise custom role hands him that work. Either level opens the Data and privacy page in organization settings. At View, he would see data retention settings, export configuration, sharing settings, geolocation settings, the US-only inference setting, and encryption-key status. At Manage, he can edit retention periods, run data exports, change sharing settings, and configure geolocation, US-only inference, and encryption.

Running an export requires Manage, so the Owner sets Privacy to "Can manage" on the role's Permissions tab, assigns the role to Hiro's group, and changes his role to "Custom."